Marguerite owns a yarn shop and has never moved product data in or out of her website. Her store is not on Shopify or Wix, and she wants to know exactly what she would have to do herself to get her listings rewritten.

The seo-ai-visibility skill in Anthropic's small-business plugin has a CSV path for its catalog refresh that covers her case, and it tells Claude to say the path plainly. The wording it supplies is:

"Export your products to CSV, send me the file, and I'll send back a version with the titles, descriptions, alt text, and SEO fields rewritten. You import it and check the first few before letting it run."

Her part comes down to three actions. She exports and sends the file, she imports the corrected version, and she checks the first few products before letting the import run.